"My operators log their time on that press, and it really does run the same every day," a cell supervisor says after a report questions her booked hours. She wants to know whether the report is calling the numbers wrong.

It is not making a final claim. The data-consolidate skill in the Claude for Manufacturing plugin treats its `probable_standard` flag as "Probable, not proven." The flag comes from the skill's backflush check, which marks per-unit run hours that sit within 1% of the routing's standard, or within about 1% across closed production work orders for the same part and operation. It says that the numbers look posted rather than measured, and the plant may know otherwise. The report names what would settle the question: the operation's labor tickets, or the ERP's backflush setting for that work center. The supervisor can check either one for her press.